Three lawyers compare notes over lunch: one is on a company's staff, one practices alone, and one works at a clinic. All three use the product-legal plugin from Anthropic's anthropics/claude-for-legal repository, and they wonder how a single tool can know where each of them should send a hard question.

It depends on the practice-setting answer in the `cold-start-interview` skill. That answer feeds the escalation matrix, the routing for matters that need someone else's judgment, and every skill in the plugin uses the matrix. The in-house lawyer is asked about routing to the GC (general counsel). For the solo practitioner, "escalate" is mapped to "consult outside counsel." For the clinic lawyer, matters route to a supervising attorney. The one answer given during setup therefore shapes routing across the whole plugin.